**Quick checklist for debugging an Android Zoom Video SDK build? Using the Zoom plugin for Claude.**

Open `RUNBOOK.md`. The `zoom-video-sdk-android` skill, which belongs to the partner-built Zoom plugin in Anthropic's `knowledge-work-plugins` repository, lists that file under its "Operations" heading and describes it as a "5-minute preflight and debugging checklist." It is the only entry under that heading. The link is relative, so the file sits beside the skill's `SKILL.md` in `partner-built/zoom-plugin/skills/video-sdk/android/`. The runbook is separate from the skill's nine-item "Start Here" reading list, which has its own troubleshooting file, `troubleshooting/common-issues.md`, as the final entry.